**Decision Guide: Human Sign-Off or a Second Model?**

"I want something to check Claude's work" can describe two different needs. In the Anthropic Go SDK for the Claude API, each maps to a different beta feature.

**A person must be able to stop an action.** Use an approval gate in a tool runner handler, the Go function that `BetaToolRunner` calls to carry out a tool. Return an error from the handler before the action starts. Claude then gets a `tool_result` with `is_error: true`, and the action does not occur. The gate needs to be safe to call in parallel.

**The request's model should have another model as an advisor.** Use the advisor tool. It is server-side, which means your program has no `tool_result` round-trip to perform. The request's top-level model is called the executor, and the model named on the tool is the advisor:

```go
params := anthropic.BetaMessageNewParams{
    Model:     "claude-sonnet-5-6",
    MaxTokens: 4096,
    Betas:     []anthropic.AnthropicBeta{anthropic.AnthropicBetaAdvisorTool2026_03_01},
    Tools: []anthropic.BetaToolUnionParam{
        {OfAdvisorTool20260301: &anthropic.BetaAdvisorTool20260301Param{Model: "claude-opus-5-6"}},
    },
    Messages: []anthropic.BetaMessageParam{
        anthropic.NewBetaUserMessage(anthropic.NewBetaTextBlock("Draft a rollout plan for the new cache")),
    },
}
response, err := client.Beta.Messages.New(ctx, params)
```

In this request `claude-sonnet-5-6` executes and `claude-opus-5-6` advises. The advisor tool needs both the `client.Beta.Messages.New` call and the flag listed in `Betas`.

**Errors mean different things in each case.**

| Situation | Result | Who sees it |
|---|---|---|
| Handler's gate returns an error | `tool_result` with `is_error: true` | Claude |
| Advisor model is not >= the executor model | 400 error | Your calling code |

The first row is the intended way to deny a call. The second signals an invalid model pair, which you fix by choosing an advisor that is greater than or equal to the executor.